**Questions and answers: agent memory and self-improvement at Rakuten**

These answers reflect what Yusuke Kaji, Rakuten's General Manager of AI for Business, told Anthropic about the agents Rakuten runs with Claude Managed Agents.

*What does memory do for a single agent?*
Kaji said Rakuten's agents with memory remember what went wrong in earlier sessions and avoid making the same mistakes again.

*What was measured?*
In Rakuten's pilot, initial critical errors fell by 97%. Cost and latency dropped by more than 30%, and Kaji reported that output quality did not suffer. These are pilot results.

*Is there a concrete example of a self-improving agent?*
Tanapat Ratana, who led Rakuten's Applied AI Group, designed one. It investigates production exceptions, sends its root cause analysis to Slack and improves itself from feedback. Ratana distributed the agent across teams, which let non-engineers set it up for their own products without relying on the engineering team.

*Why did Kaji say memory matters beyond one agent?*
His argument was that the organization itself learns when agents retain memory at scale. Institutional knowledge today is fragmented across people, documents and systems. With agent memory, each insight that one agent gains becomes available to the entire system. In his words, "Individual learning becomes organizational learning instantly."

*What new work did he expect this to open up?*
Kaji said the new categories are "not just harder tasks" but tasks that require the full breadth of what the organization knows.